A session transcript stays in place after an agent finishes its work and goes away when you delete it, because a session in Claude Managed Agents (beta) is a stateful resource. That applies to sessions that pursue an outcome, meaning a defined end result graded against a rubric. Apart from self-hosted Managed Agents under Legacy ZDR, such work is not eligible for ZDR, which stands for zero data retention.